**Q: After a hand-run CDK deploy of the Long-Horizon Coding Agent Demo, my container starts, logs the handler init, and then there's total silence. Where would you look first?**

Check the `agentCoreRoleName` value you deployed with, which must match exactly. In Anthropic's archived riv2025-long-horizon-coding-agent-demo repository, the container execution role is `claude-code-agentcore-role`. The onboarding guide warns that deploying CDK with the wrong `agentCoreRoleName` attaches the IAM policies to the wrong role, the auto-created `AmazonBedrockAgentCoreSDKRuntime-*` role. The container then starts but crashes silently, because it can't access Secrets Manager, SSM or CloudWatch. The symptom is the one you describe: zero log entries after the initial handler init. The guide says to always deploy with this target, which passes the correct defaults:

```bash
make deploy-infra
```